**Q: Lumin plugin for Claude: what's it good for?**

Its listing on the Claude marketplace names four uses. The first is getting contracts signed faster. The second is keeping track of agreements that are still waiting on signatures. Third, it helps with reusing your standard templates so that you don't start from scratch. The fourth is keeping signed records organized. Those benefits are the listing's own claims about the plugin. They rest on what Claude can do once Lumin is connected: draft contracts, generate documents from Lumin templates, send signature requests, check who has signed, send reminders and download signed copies.